"What should we be watching when they report next week?" a portfolio manager asks his team about a chipmaker in the fund. The numbers are not out yet, and he wants the optimistic and pessimistic cases laid out beforehand.

Earnings Reviewer, a plugin in the Claude marketplace, has a skill for this stage called earnings-preview. Its listing says that it builds pre-earnings analysis made up of estimate models, scenario frameworks and key metrics to watch. The time to use it is before a company reports quarterly earnings, in order to prepare positioning notes and set up bull/bear scenarios, which are the favorable and unfavorable cases for the stock. For the chipmaker, the team would run earnings-preview ahead of the report date, and the key metrics to watch would address the manager's question.